An inside sales rep receives a request for a custom part and has to answer a simple question: how much do we charge? With the Claude for Manufacturing plugin installed, typing "what should we charge" is enough to bring in the quote-build skill. Its description also lists "build the quote," "price this job," "quote this RFQ" and "the customer came back on price" as requests it is meant for.

The skill produces a make-to-order quote from three things: the intake form that describes the inquiry, comparable prior jobs, and cost history. Every number is traced to where it came from. Material, for instance, is priced at what the plant actually paid on a named purchase order, and margin appears on its own line. The skill's reasoning is that a price whose cost basis is shown can be defended.